Deploying a `managed-settings.json` file or an MDM policy to computers restricts plugin marketplaces only for Claude Code on those machines. To have Claude, Claude Desktop and Cowork refuse unapproved Git repositories as marketplaces, an Owner or Primary Owner must define `strictKnownMarketplaces` (allow list), `blockedMarketplaces` (block list) or both in Organization settings. From then on, personal additions in Customize and organization-wide additions are both screened, while Anthropic-built marketplaces are exempt from refusal.